Priya, a backend developer, opened her browser's network tools while testing several Model Context Protocol (MCP) servers from one tab of the MCP Inspector web client. She expected a separate long-lived stream for each connection and found only one, so she suspected a bug.

The single stream is intended. The web client is a single-page app backed by a small Node server, which holds each MCP connection open as a session. A browser allows only six HTTP/1.1 connections per host, and every tab of that origin shares those six. Each Inspector tab therefore holds exactly one open event stream to the backend and routes every session it opens onto that stream. The number Priya should watch is her count of open Inspector tabs: enough of them can still use up the browser's pool, at which point the browser queues requests.